**Q: Hi! I've found the twelve legal plugins in claude-for-legal, but I'm lost on the other top-level folders. Where do the cookbooks, the vendor plugin and the helper scripts live?**

Four directories in the anthropics/claude-for-legal repository sit beside the first-party plugins. Vendor-maintained plugins, namely CoCounsel, go in `external_plugins/<vendor>/`. Cookbooks for Claude Managed Agents go in `managed-agent-cookbooks/<name>/`, each with an `agent.yaml`, a `subagents/` folder and a `steering-examples.json`. Shared templates, company-profile and dashboard, are kept in `references/`. The `scripts/` directory has five files: `validate.py`, `lint-tool-scope.py`, `orchestrate.py`, `deploy-managed-agent.sh` and `test-cookbooks.sh`.